A backend developer watches Claude Fable 5.2 stream three paragraphs of an answer and then stop with a block. Since the response never finished, he assumes the request was free and leaves it out of his cost estimate.

He should count it. Billing for blocked requests on Claude Fable 5.2, Fable 5.1, and Fable 5 depends on when the block happens. If a request is blocked midstream, after Claude has started responding, two things are charged: the input tokens and the tokens streamed before the block. Both are charged at the rates of the model that produced them.

In his case Fable 5.2 produced the partial answer, so his input and those three paragraphs are charged at Fable 5.2 rates. If the conversation then moves to a fallback model, that model's response is charged separately.